**Post-incident review: an installed Agent Skill that sat idle**

*Summary.* A logistics team running `claude-sonnet-5` on the Claude API built a custom Agent Skill for PDF work. An Agent Skill is a modular package of instructions, metadata, and optional resources such as scripts and templates. The Skill was present in the environment, but the team saw requests about shipping forms handled without it.

*What the team expected.* Skills come in two kinds: pre-built ones from Anthropic and custom ones that developers write. Claude picks up either kind automatically once it is available and relevant to the request, so nobody planned to invoke the Skill by hand.

*Cause.* The `description` in the YAML frontmatter read only "PDF helper." An engineer had kept it terse out of worry that the team's twenty Skills would crowd the context window. The `description` is the text that Claude compares with a request when deciding whether to trigger a Skill, and these two words said neither what the Skill does nor when it applies.

*Why the worry was misplaced.* Until a Skill is triggered, only its name and description occupy context. Claude loads this Level 1 metadata at startup and places it in the system prompt, which is why many Skills can be installed without a context penalty.

*Fix.* The frontmatter was rewritten:

```yaml
---
name: pdf-processing
description: Extract text and tables from PDF files, fill forms, merge documents. Use when working with PDF files or when the user mentions PDFs, forms, or document extraction.
---
```

The first sentence of the description lists the capabilities, and the second names the situations that call for them.

*Action item.* Every Skill the team adds is now checked for both halves of the description, the "what" and the "when."